**Where extra slash commands can come from**

When you type `/` in Claude Code, the list of available commands can include entries supplied by your connected Model Context Protocol (MCP) servers. A server is able to expose prompts, and Claude Code turns them into commands you can run, unless the server uses the reserved name `anthropic-skills`. Those server-supplied entries are MCP prompts.